Lena maintains the backend of a small fitness app, and its PostgreSQL database keeps growing. She suspects a few tables account for most of it, and she wants them ranked with the biggest first.

For table sizes in PostgreSQL, the `/explore-data` skill of Anthropic's Data Analyst plugin uses this query when a data warehouse is connected:

```sql
SELECT relname, pg_size_pretty(pg_total_relation_size(relid))
FROM pg_catalog.pg_statio_user_tables
ORDER BY pg_total_relation_size(relid) DESC;
```

The query reads from `pg_catalog.pg_statio_user_tables`. It returns each table's `relname` next to its size, which is computed by `pg_total_relation_size(relid)` and passed through `pg_size_pretty`. Sorting on `pg_total_relation_size(relid)` with `DESC` orders the list from largest to smallest, so Lena's biggest tables appear at the top. The skill labels this pattern as PostgreSQL, as it does its queries for listing tables and column details.